**Q: I'm writing my first workflow with Claude Code Action. Is there anything I should put in the prompt every time, before my actual request?**

Yes. Start with the GitHub context. The Claude Code Action solutions guide (`docs/solutions.md` in the `anthropics/claude-code-action` repository) advises always opening the `prompt` input with two lines, one naming the repository and one giving the pull request number. Your own instructions come after them:

```yaml
prompt: |
  REPO: ${{ github.repository }}
  PR NUMBER: ${{ github.event.pull_request.number }}
  [Your specific instructions]
```

The `REPO` line takes its value from `github.repository`, and the `PR NUMBER` line takes its value from `github.event.pull_request.number`. Replace the bracketed placeholder with the task itself, such as a request to review the pull request for potential bugs.